While writing the architecture notes for a garden-supply reordering agent, a developer reaches the part on data flow and pauses. The agent has Claude browse vendor catalogs, so who performs the clicks, and what does Anthropic keep of the pages?

The agent uses the browser use tool on Claude Platform (`browser_toolset_20260801`), which is a client-side tool. The developer's application runs every call in its own browser. Anthropic does not run browser actions, and it does not retain page content beyond standard API handling.

The tool is also eligible for zero data retention (ZDR), with one qualification: restrictions apply to Covered Models. The notes should record that condition next to the eligibility, and the developer should check whether the agent's chosen model is a Covered Model. Page text and screenshots that the application returns as tool results do go to the API in its requests, where standard handling applies.